**Briefing for product teams: bringing a roadmap to AI use case triage**

This briefing covers what to expect from the use-case-triage skill, which Anthropic publishes in the ai-governance-legal plugin of its claude-for-legal repository. The skill classifies AI use cases as approved, conditional or not approved. The plugin describes every output as a draft for attorney review, not a legal conclusion.

**A roadmap is handled as a batch.** When several use cases arrive together, Claude is told to work through each one and lead with a summary table. Its columns are the item number, the use case, the classification, and the key condition or blocker. Detail follows for each conditional or not-approved entry, so every row other than a clean approval is expanded.

**New AI features may be routed to product counsel.** For a new product feature involving AI, the skill has Claude say: "If this use case is part of a product launch, loop in product counsel." It then names `/product-legal:launch-review`, provided that plugin is installed. The launch review detects the AI component and routes to the ai-governance-legal plugin.

**Handoff flags are selective.** The skill has two cross-plugin handoffs, one for privacy and one for product counsel. Claude is instructed to raise only those that are actually relevant to the use case in hand and not to attach both to every triage as boilerplate. Different roadmap items can therefore carry different flags, or none.

**Vendor assurances do not replace an assessment.** If a team reports that the vendor says its AI is safe, Claude flags that the vendor's position is no substitute for the company's own impact assessment. The skill stresses this especially for the elevated and high governance tiers, the upper two of the Standard, Elevated and High levels set in the team's practice profile.